Checking one person's current role in a Claude Enterprise organization does not require paging through the full member list. If the member's ID is known, the Claude Admin API can return that single record to any Enterprise Admin API key that has the `read:members` scope. The ID goes in the URL path of `GET /v1/organizations/users/{user_id}`. Python code reaches the same endpoint through the SDK's `retrieve` method on `client.organization.users`:

```python
import anthropic

client = anthropic.Anthropic()

member = client.organization.users.retrieve("user_01AbCdEfGhIjKlMnOpQrSt")
print(member.role)
```